The `ZoomVideoSDKVideoAspect_` options set how video fits its window in Canvas API rendering. The Zoom plugin's Windows Video SDK example describes four. `ZoomVideoSDKVideoAspect_Original` letterboxes or pillarboxes to show the full video. `ZoomVideoSDKVideoAspect_FullFilled` fills the window and may crop, for full coverage. `ZoomVideoSDKVideoAspect_PanAndScan` applies a smart crop. `ZoomVideoSDKVideoAspect_LetterBox` adds black bars to preserve the aspect. The option is the second argument of `subscribeWithView`.

```cpp
ZoomVideoSDKErrors err = canvas->subscribeWithView(
    hwnd,
    ZoomVideoSDKVideoAspect_PanAndScan,
    ZoomVideoSDKResolution_Auto
);
```